A country director waits days for a summary of what communities have been saying and asks whether any aid team has shortened that wait. Team members at CARM, Prosper Global's Community Accountability Reporting Mechanism, reported two figures from pilot testing with Claude. Feedback analysis that used to take up to a week took about an hour. A report that took 8 hours to produce took 30 minutes. In the CARM test flow, Claude translates feedback, tags it by theme, and proposes a severity grade, which a trained staff member reviews. Both figures are the CARM team members' own reports, and they come from a period when the humanitarian organization was still testing Claude and had not integrated it into a full production system.